Hana operates self-hosted runners for a company whose repositories are on Bitbucket, some with remotes at ssh.bitbucket.org. A Claude Code update is about to reach her users, and she needs to know what to do first.

Claude Code 2.1.335 began treating ssh.bitbucket.org as Bitbucket Cloud. Sessions name bitbucket.org as their source, `--teleport` matches them, and OpenTelemetry repository attributes report bitbucket.org.

The runner side changed too. This option now also covers bitbucket.org sources:

```
--git-ssh-rewrite ssh.bitbucket.org
```

Because of that wider reach, its key needs access to those bitbucket.org repositories. Order matters: Hana should update the runners before users' CLIs update. Her checklist is to confirm the key's access to the bitbucket.org repositories and upgrade the runners ahead of the users.